**Q: I'm skimming the Code with Claude sessions. What actually happens in the one called "Agents that remember", and how long is it?**

"Agents that remember" is a 45-minute workshop at Code with Claude, and its description lays out two steps for participants. In the first, they wire persistent memory onto a Claude agent, meaning memory that lasts after a session ends. The second step brings in Dreaming, which participants use to batch-consolidate the agent's past transcripts into structured recall. The order matters in the description: memory is attached first, and Dreaming follows. Participants do this work themselves, and the stated aim is that they hold an agent that remembers across sessions by the time the 45 minutes are up.